**Reference: Bling MCP Tool Names for Records**

Bling MCP is a Claude marketplace plugin that gives Claude access to a Bling ERP account. Many of its tool names pair a verb with a type of business record, and several record types have both a `create` tool and a `get` tool.

| Record type | `create` tool | `get` tool |
|---|---|---|
| Sales order | `createSalesOrder` | `getSalesOrder` |
| Purchase order | `createPurchaseOrder` | `getPurchaseOrder` |
| Proposal | `createProposal` | `getProposal` |
| Contact | `createContact` | `getContact` |
| Product | `createProduct` | `getProduct` |

Products have three further tools beyond that pair: `createProductCategory`, `createProductGroup` and `createProductSupplier`. For company data, the plugin provides `getCompanyBasicData`.

The sales order pair sits within the plugin's sales and orders capability. That capability lets a user query the sales orders that are open, follow the status of orders, and watch fulfillment across multiple marketplaces. Purchase orders are a separate record type with their own two tools, so `getSalesOrder` and `getPurchaseOrder` should not be confused.

The size of the command set is a deliberate choice, according to the plugin's marketplace listing. Under the heading of token-efficient design, the listing says that Bling MCP features a curated set of 49 targeted commands. The stated goals of that design are to minimize token usage and to keep AI sessions cost-effective.